Up to 100 GB of disk can be chosen for the Claude Science virtual machine, the separate environment where code runs by default, when the computer is a Windows PC with Claude desktop app version 19.39161 or later. The choice can't be reversed downward, because the disk can't be shrunk later. The option is called **Disk size**, and it sits with **Memory limit** and **Processor limit** after you select **Compute** and then your computer under **Remote compute**.